`openid` is the scope value that makes a sign-in with Claude request return an ID token, the token that identifies the person who signed in. It goes in the `scope` authorization request parameter, which is required and accepts one or more sign-in scopes. A request for both an ID token and the person's email address uses this value:

```
openid email
```

When `openid` is left out of `scope`, no ID token is issued. Signing in with Claude is in beta, so its parameters and behavior can change.